Transcript reading is one of the disciplines on which the `/claude-api hillclimb` workflow depends. When improving a Claude-powered app in rounds against a fixed eval, the workflow calls for reading the actual transcripts, meaning the records of what happened in the eval cases, rather than pattern-matching on summary statistics. The loop of running, changing and re-running is simple, and habits like this one decide whether it works.